# Ending a plugin server sign-in made outside Code

A user who no longer wants Claude Desktop on 3P signed in to a plugin's remote MCP server, for a sign-in made outside Code, can end it without an administrator. The sign-in is removed from the device, while revocation at the authorization server happens only when that server supports it. The control is **Disconnect**, found by opening **Plugins**, selecting the plugin, and opening the server's page.